Claude API prompt caching came out as the biggest single cost lever on every model and every benchmark that Anthropic measured. At high hit rates, meaning most input is served from the cache, it lowered agent-loop cost several-fold. The feature leaves the resending of the conversation in place and bills already-cached content at the model's cache-read rate, a small fraction of base input price. The measured result is directional and does not guarantee a figure for a particular project.